**Reading the path prefix `messages.2.content.0`**

`messages.2.content.0` is an example of the path that opens most async tool error messages from the Claude Messages API. The path identifies the block or field that caused the error, and this one means the first content block of the third message, because counting starts at zero. Not every message carries such a prefix. A full message looks like this:

```text
messages.2.content.0: a `tool_result` can set `status: "running"`, or follow an earlier result of the same call, only when the call's tool is a custom tool that the request defines.
```